**`kms:EncryptionContext:anthropic:compartment_uuid`**

`kms:EncryptionContext:anthropic:compartment_uuid` is the condition key that lists allowed workspaces in an AWS KMS key policy for Anthropic's customer-managed encryption keys (CMEK). Its values are compartment IDs, one for each workspace that uses the key, and it sits under the operator `StringEqualsIfExists` within the statement's `Condition` block:

```json
"StringEqualsIfExists": {
  "kms:EncryptionContext:anthropic:compartment_uuid": ["<COMPARTMENT_UUID>"]
}
```